One question picks the fix for a Go module on `go.example.com`, a host missing from Anthropic's well-known list, inside a Claude Managed Agents (beta) sandbox on `limited` networking: has `proxy.golang.org` cached the version? If not, add the host to `allowed_hosts`, along with any separate host that keeps the code, and have the agent run `go env -w GOPRIVATE=go.example.com` ahead of the fetch. If so, only the checksum lookup fails, and `go env -w GONOSUMDB=go.example.com` is enough. Both commands disable checking against `sum.golang.org`, which is acceptable only for a host you trust.